# Design Note: One Visible Tool and a Mocked Back End

The Claude Cookbook recipe "Tool search with embeddings" (November 24, 2025) is a Python demonstration of client-side tool search that uses the `anthropic` SDK and `claude-sonnet-5-5`. Three of its choices deserve attention before the code is adapted.

**The starting tool set has one member.** Supplying every tool definition up front consumes the context window and raises latency and cost, and it becomes impractical beyond about 100 tools. The recipe therefore begins by giving Claude only `tool_search`, a custom tool that looks up other tools by meaning. Each of the eight tools in its library is discovered through that search.

**The description carries the usage rule.** With no other tool offered at first, the wording of this one has to explain its purpose and timing. It reads in full: "Search for available tools that can help with a task. Returns tool definitions for matching tools. Use this when you need a tool but don't have it available yet." The first two sentences say what the tool does, and the third says when to call it.

**Execution is simulated.** Discovered tools run through one function:

```python
def mock_tool_execution(tool_name: str, tool_input: dict[str, Any]) -> str:
```

Its body is a chain of `if` and `elif` tests on `tool_name`, and each branch returns a `json.dumps(...)` string. Much of the content is random: the `get_weather` branch draws humidity from `random.randint(40, 80)`. The function exists for demonstration only, and in a real application these executions would reach actual APIs or services.